**Worked example: answering a counterparty's redline with Claude for Word**

An associate receives a services agreement that the other side has marked up. Her partner has also left five comments on it. She uses Claude for Word, the Microsoft Word add-in that is generally available on Pro, Max, Team, and Enterprise plans.

Before she starts, she considers where the file came from. Claude for Word should be used only with trusted documents, because counterparty files can contain hidden instructions that manipulate the add-in, an attack called prompt injection. Claude asks for confirmation before a risky operation runs, and she reads each confirmation carefully.

Her first prompt concerns the redlines, meaning the revisions that the other side proposed: "What did the counterparty change, and which revisions are dealbreakers?"

Suppose the indemnification clause now protects only the counterparty. She works in tracked changes mode, where every edit lands as a revision that can be accepted or rejected in Word's native review pane, and asks: "Make the indemnification mutual and insert our standard fallback language."

The partner's notes come next: "Work through all five reviewer comments as tracked changes." When Claude works through comment threads, it edits the anchored text and replies with what it changed.

Two checks remain, and both are hers. She compares the new indemnification wording with her firm's playbook and standard positions, because Claude's outputs should be verified against them. She then goes through each tracked change before accepting it, as Anthropic's best practices say to do every time. The agreement goes back to the counterparty only after that review, since Claude for Word is not recommended for counterparty sends without human review.